# Worked example: planning the rest of the "Build an MCP server" course

Priya has written a small MCP (Model Context Protocol) server with two tools, and her teammates now want to use it. She lists what remains to be done and maps each item to Claude Academy's course "Build an MCP server".

Her first item is wording, because she has put little thought into how her tools are described or what they say when they fail. The course groups both subjects under "Write tool descriptions and error messages", where tool descriptions get one lesson and error messages get another.

Next on her list is a question about design. So far everything on her server is a tool, and she wonders whether some of it belongs in another form. "Choose what to expose" is the part for this: it weighs MCP tools, resources and prompts against each other, then spends a lesson each on adding a resource and adding a prompt to a server.

Sharing accounts for the rest of the list, and all of it falls under "Serve it to other people":

- Her teammates need an address for the server, which is the subject of the lesson on giving an MCP server a URL.
- She has to decide how they sign in, and a lesson covers choosing a sign-in option.
- Her second tool needs data from the first, which matches the lesson on passing data between MCP tools.
- One tool is slow, so she marks the lesson on keeping long-running tools from timing out.

That timeout lesson is the last one before the course quiz. Priya sets aside 15 minutes for the quiz, the only one in the course, and the completion badge comes after it.